**Retry logic for half-finished database migrations**

A school-scheduling vendor has a coding agent on Claude Opus 5.6 that rewrites database migration scripts. Long turns kept ending partway through, so the developer wrote a loop that detects the cutoff and asks the model to continue. The output limit had been sized from the length of typical visible replies.

That sizing is the cause. Claude Opus 5.6's thinking counts toward `max_tokens` even when the thinking isn't returned to the application, so a limit based only on visible text can cut off a long turn. For agentic coding on the Claude API, the recommended setup is to set `max_tokens` to 128,000 and stream the response:

```json
{"model": "claude-opus-5-6", "max_tokens": 128000}
```

The same limit is named `maxTokens` in the Java and PHP SDKs and `MaxTokens` in the C# and Go SDKs.